`end_user_invite_requested` is a Compliance API activity type recorded when a non-admin member submits an invite request for a new member of the organization. It marks the submission of the request by someone who is not an admin. The type is one of the values accepted by the `activity_types[]` query parameter of the activity list endpoint:

```
GET /v1/compliance/activities?activity_types[]=end_user_invite_requested
```